**`claude plugin install --scope project`**

`claude plugin install` with `--scope project` installs a Claude Code plugin that a project's `.claude/settings.json` enables. Run it in a shell from the project, and use the plugin's key from the `enabledPlugins` setting as the argument:

```shell
claude plugin install <name>@<marketplace> --scope project
```

After installing, load the plugin by running `/reload-plugins` in your session or by starting a new session. Each of your clones needs its own install. Choosing `--scope user` instead covers all your projects.